A developer queues a website migration for an agent built on Claude Fable 5.1, goes to lunch, and returns to a transcript ending in "Shall I apply this?" She had already asked for that change. Her workaround is a script that types "continue" whenever the agent pauses.

She is seeing a known behavior. Unless it is prompted to finish, Claude Fable 5.1 sometimes narrates its next move ("Next, I'll …") and ends the turn without making it, or it requests approval for a step that the original request covered. Someone must then answer "continue" or "go ahead." That rhythm suits pair programming and other human-in-the-loop work, but it leaves the model's long-horizon capability, its ability to sustain lengthy tasks, partly unused. For her unattended migration, the remedy is system prompt text telling the model that the user isn't watching, that requested work needs no further permission, and that stated next steps should be carried out.